**We removed a group last week, yet it still appears when I list groups with Claude Code managed settings. And our defaults don't appear at all. Is the list broken?**

Both things you noticed are intended behavior of `GET /v1/organizations/claude_code/managed_settings/rbac_groups`, part of the beta Claude Code Managed Settings API for Claude Enterprise organizations.

An RBAC Group that has been deleted keeps showing up in the list as long as it still has Claude Code managed settings. You can spot such an entry by its `rbac_group_status`, whose `type` is `deleted`. The default settings, on the other hand, are deliberately excluded, so this endpoint will never return an entry for them. When counting groups that are currently in your organization, filter on status instead of trusting the length of the list.